**How to Trace a Link-Handling Question in a Zoom Virtual Agent iOS App**

Suppose an iOS app built from the Zoom Virtual Agent samples handles a link in an unexpected way. The partner-built Zoom plugin for Claude, kept in Anthropic's knowledge-work-plugins repository on GitHub, has an iOS reference map in its Virtual Agent skill whose links and observations suggest an order of work.

1. **Open Zoom's documentation.** The map points to four core pages on developers.zoom.us under the path `/docs/virtual-agent/ios/`. Their final path segments are `get-started/`, `integration-scenarios/`, `javascript-events/` and `resources/`, covering getting started, integration scenarios, JavaScript events and resources.

2. **Inspect the delegate.** The map observes that the samples divide URL routing policy, meaning the rules for what happens to a link, between two mechanisms. Delegate interception is one of them, so check what the delegate does with the URL.

3. **Inspect the message handler.** Message-handler command processing is the other mechanism. Since the policy is shared between the two, an answer missing from the delegate may lie in the code that processes commands.

4. **Use either language as a reference.** The samples come in Swift and Objective-C, and the map records that the two variants expose equivalent bridge behavior. If one version is hard to follow, the other can serve as a cross-check on how the bridge behaves.

Steps 2 to 4 rest on what the plugin lists as observed sample patterns, so they describe the sample code. An app that has since changed its own routing code may differ from the samples.